Organization settings > Billing is the place where a Claude Team plan subscription gets canceled. An Owner or Primary Owner opens Organization settings, goes to Billing, and cancels the organization's Team plan access from there. Once that's done, the organization isn't charged for the next billing cycle, and the team can keep using Claude until the current cycle ends.